Two agents, one repository, and a mess by lunchtime: Wen, a mobile developer, had one Claude Code session fixing the login screen and another rewriting the networking layer. Both worked in the same folder, both touched the same shared files, and she could no longer tell which edit belonged to which job.

Worktree isolation in Claude Code addresses this collision. In this mode Claude runs in a separate git worktree under `.claude/worktrees/`, and its changes stay on a separate branch in a separate directory. Parallel agents therefore each edit their own copy of the files.

Wen can start each session with `claude -w`. If the parallel workers are subagents, the helpers that a session delegates tasks to, she sets `isolation: worktree` in their config. The login fix and the networking rewrite then sit on different branches.